**What the Millentic connector is for**

The Millentic connector for Claude carries this summary in the Claude marketplace: "Query your business data and build dashboards, automations and internal apps." Its intended users are finance and operations teams who need reliable numbers and want their reporting under control. There is one stated prerequisite, which is that the user must have a Millentic account.